The `status` field of a `BetaAPIKey` object, the Claude API's description of an organization's API key, holds one of four strings: `"active"`, `"archived"`, `"expired"` or `"inactive"`. A key that has been turned off with the beta Disable API Key endpoint (`POST /v1/organizations/api_keys/{api_key_id}/disable`) has the status `"inactive"`, and requests that use it are refused until it is enabled again.